**Q: I assume the Apple support in OG Ads Manager is limited to App Store campaigns, like the Apple Search Ads name suggests?**

No, it reaches further than the App Store. The apple-ads component of the OG Ads Manager plugin for Claude covers Apple Ads, formerly called Apple Search Ads, with Opus Growth, and the Claude marketplace listing names both App Store and Apple Maps campaigns. The component also includes ad accounts, ad groups, keywords and negative keywords, and ads and creatives. As with any ad account change in this plugin, the listing says an edit returns a preview first and applies only once you confirm.